With standard tool calling, a Claude API request gives Claude its tool definitions up front and involves no search step. It is a better fit than the tool search tool, which discovers and loads definitions on demand, in three cases. The first is an application with fewer than 10 tools. The second is a workload in which every request uses every tool. The third is a set of definitions so small that the total across all tools stays below 100 tokens.